**Can the goodbye email be left to Anthropic?**

To trim scope, the developer of a ferry timetable announcement writer considers dropping the notice that goes to operators when their billing link ends, assuming Anthropic sends one anyway.

For Linked billing in Claude Platform OAuth (beta), that depends on how the unlink happens. When the app's back end unlinks a customer, either through `auth.claude.com` or through the Claude API, Anthropic emails the members of the customer's organization who hold the Admin or Billing role. When the developer's team clicks **Unlink** in the Claude Console, Anthropic sends the customer no email.

Even on the back-end routes, Anthropic doesn't guarantee that the email is sent or delivered. The notice should stay in the product and go out after every unlink, whichever route ended the connection.